**Q: Odd one. I named my MCP server `anthropic-skills`. Claude Code uses its tools fine, but none of its prompts show up when I type `/`. Did I break the server?**

The name is the cause. Claude Code reserves `anthropic-skills` for skills synced from claude.ai, so prompts from an MCP server with that name don't appear as commands. The server's tools still work, which matches what you're seeing. Rename the server in your MCP configuration and Claude Code will list its prompts. They then appear in the `/` command list as `/servername:promptname (MCP)` under the new name, and you can also run them by typing `/mcp__servername__promptname`.